**`ant` CLI 1.33.0 and `EnvironmentWorker`: workers that mount memory stores**

The `ant` CLI at version 1.33.0 or later can act as a worker that mounts memory stores in a self-hosted Claude Managed Agents sandbox. `EnvironmentWorker` does the same job and is available in the Python, TypeScript, and Go SDKs. A worker is the process you run that downloads each attached store into the sandbox and syncs the agent's changes back. One of these two workers is required for the feature, which is in beta on the Claude API.